**Plan review: running the runners for a Claude Code self-hosted environment**

A platform team on an Enterprise plan drafted a rollout for a self-hosted environment, the public beta for Team and Enterprise organizations that executes Claude Code cloud sessions on the organization's own hosts. Runners are the programs on those hosts that execute sessions. The reviewer commented on four statements in the draft.

> "One large runner will handle everyone's sessions simultaneously."

A runner does execute multiple sessions at once, up to its configured capacity, but only for one owner at a time. It locks to that owner upon claiming its first session, so that code checked out for one owner never mixes with another's. Simultaneous work from different owners needs more than one runner.

> "Runners have to be started by hand and left on."

Starting runners yourself and keeping them running is valid, and there is an alternative. The autoscaling orchestrator starts runners as sessions queue. It is a second process, and hosting it is your team's job.

> "Anthropic pushes each session to a runner and supplies the repository."

The order is different. Anthropic's control plane places the session on the environment's queue, and a runner claims it, clones the repository that the developer chose, and starts a Claude Code process on your host. The plan needs a line for git credentials, since the runner authenticates to your git host with credentials that you configure.

> "Self-hosted sessions won't count against our usage."

They will. These sessions consume the organization's Claude Code usage just as sessions in Anthropic-hosted environments do.